When joining a Zoom Video SDK session gives auth errors, the cause is mismatched JSON Web Token (JWT) claims or a token that has expired. If local video works but remote video does not, the app lacks an event-driven flow for attaching remote video. With no media stream at all, the thing to check is that `getMediaStream` is called after `join`. These three pairings are the fast decision tree of the Video SDK 5-Minute Preflight Runbook, in the partner-built Zoom plugin of Anthropic's `knowledge-work-plugins` repository.